A caterer's menu-costing app needs an undo for attachments. Copying the pattern of the attach call, the developer wrote a detach helper that passes the session's ID first and the uploaded file's ID second.

Both choices are wrong for Claude Managed Agents in the Ruby SDK. A resource is something attached to a session, such as a file, and an attached file gets its own resource ID, which looks like `"sesrsc_01ABC..."`. The methods `add` and `list` take the session ID as their positional argument. `delete` differs: the resource ID is positional, and the session ID is the keyword `session_id:`.

```ruby
resource = client.beta.sessions.resources.add(
  session.id,
  type: "file",
  file_id: file.id
)

listed = client.beta.sessions.resources.list(session.id)

client.beta.sessions.resources.delete(resource.id, session_id: session.id)
```

The corrected helper stores `resource.id` from the `add` result and passes that value, not `file.id`, when a user undoes the attachment.